# Where auto mode stops and asks: Claude Code 2.1.257

Auto mode is the Claude Code permission mode that approves actions without a prompt for each one. Version 2.1.257, released on September 1, 2026, narrowed what passes unquestioned, and each change concerned Claude reaching past the area it was given.

**Escaping containment.** A new rule named Containment Escape covered three kinds of action: fetching credentials from cloud metadata, evading egress limits, and reaching across tenants. Auto mode stopped approving these automatically. The exception is an environment that marks such actions as expected.

**Reading beyond the working directories.** The release added a prompt that appears before the first file read outside the working directories. It is shown one time, not on every read, and it offers the option to block those reads. The setting behind that option is `permissions.blockReadsOutsideWorkingDirectories`.

**Reading other people's artifacts.** In Cowork and in claude.ai cloud sessions, opening an artifact that is not yours began to require your approval every time. Auto mode does not waive this question.

**Adding network locations.** A related change applied to the three ways of adding a directory: the `--add-dir` flag, the `/add-dir` command, and the `additionalDirectories` setting. All three began to refuse network paths, meaning UNC shares and `/net/<host>` automounts, and they show a message before touching the path. Windows users who need a share can give a mapped drive letter.

The four changes differ in kind. Containment Escape withdrew automatic approval, the outside-read check asks once, the artifact check always asks, and network paths are refused.